Company's Own Transactions is the first of two parts of M&A Activity in S&P Global's Investment Banking / M&A tear sheet, as specified by the tear-sheet skill in anthropics/financial-services. The table has five columns: Date, Target / Divested, Deal Value ($M), Type and Rationale, with Type being Acquisition or Divestiture. Deal Value must stand as a dedicated column and may not be merged into a Notes or Rationale column. If no deals are found, the sheet reads "No disclosed transactions in the last 5 years."